**Can I run the Claude apps gateway without a database just to try it on my laptop?**

No. The Claude apps gateway needs a Postgres database, and when none is configured, boot exits with a config validation error that names `store.postgres_url`. Set that key in `gateway.yaml`, the file the gateway reads at boot.

For local development you don't need a permanent database. A throwaway container is enough:

```
docker run --rm -p 127.0.0.1:5432:5432 -e POSTGRES_HOST_AUTH_METHOD=trust postgres
```

Start the container, point `store.postgres_url` at it, and boot the gateway again. This command is meant for local development.